Creating a Managed Agents deployment from Rust is a POST to `/v1/deployments`, made by `create(DeploymentCreateParams)` in the Anthropic Rust SDK. One existing deployment is addressed at `/v1/deployments/{deployment_id}`, where `retrieve(DeploymentRetrieveParams)` sends GET and `update(DeploymentUpdateParams)` sends POST. Each of those calls yields a `BetaManagedAgentsDeployment`. A GET on `/v1/deployments` through `list(DeploymentListParams)` yields `Page<BetaManagedAgentsDeployment>`. Together with `archive`, `pause`, `run` and `unpause`, they form the eight methods of the beta accessor `client.beta().deployments()`, which offers no way to delete a deployment.

```rust
// params: DeploymentCreateParams
client.beta().deployments().create(params).await // BetaManagedAgentsDeployment
```